Mid-Ohio Food Collective took its FreshTrak platform to Houston, where the food bank serves roughly 1,600 partner agencies across 18 counties. FreshTrak is the Food Collective's software for pantries and food banks, built with Claude. According to Anthropic's case study, the Food Collective mapped the Houston food bank's entire neighbor-services model, meaning its services for the people it helps, against FreshTrak in a single working session and left with a 90-day build plan.